**A harmless Claude Code exit between turns in VS Code on Windows**

Windows users of the Claude Code VS Code extension on versions before v2.1.273 saw a process-exit error whenever the native build made a particular exit at a turn boundary, even though no work was lost. From v2.1.273, the extension ends the session silently in that case, provided no message is waiting and no background task is running, and sending another message picks the conversation back up. The exit in question carries code `4294967295` and occurs just after a turn completes.